`go.sum` matters in a Claude Managed Agents (beta) cloud sandbox on `limited` networking whenever a Go module's host is absent from Anthropic's list of well-known public hosts. A version that `go.sum` already records requires no checksum lookup. A version that it lacks cannot be added, because `sum.golang.org` replies with a 404 error for such modules. The rule covers dependencies as well as the module being fetched. `proxy.golang.org` is limited for these modules too, returning only versions that are already in its cache.